Allow, deny, or ask: when one tool in Claude Managed Agents (beta) can end up with any of these three outcomes, the server is making the determination for each call. The permission policy behind that behavior is `auto`. If you are wondering what the checking costs, Anthropic-hosted Claude Managed Agents doesn't bill for these checks. Keep in mind that the server asks you only in some cases, and a call may run with nobody approving it. A workflow where someone has to approve every call needs `always_ask` instead.